Kwame's museum runs online gallery tours for visitors abroad, and he is adding on-screen text of what the guide says to the Windows tour app. He needs to know which events bring the text and which report trouble.

The Zoom Video SDK for Windows answers with four live transcription callbacks in `IZoomVideoSDKDelegate`, its C++ event interface. The Windows API reference in the Zoom plugin of Anthropic's knowledge-work-plugins repository declares `onLiveTranscriptionStatus` with a status value. Two callbacks, `onOriginalLanguageMsgReceived` and `onLiveTranscriptionMsgInfoReceived`, each deliver an `ILiveTranscriptionMessageInfo*`. The error callback, `onLiveTranscriptionMsgError`, takes two `ILiveTranscriptionLanguage*` values, the spoken language first and the transcript language second, and has no error code parameter.

```cpp
virtual void onLiveTranscriptionStatus(ZoomVideoSDKLiveTranscriptionStatus status) = 0;
virtual void onOriginalLanguageMsgReceived(ILiveTranscriptionMessageInfo* messageInfo) = 0;
virtual void onLiveTranscriptionMsgInfoReceived(ILiveTranscriptionMessageInfo* messageInfo) = 0;
virtual void onLiveTranscriptionMsgError(ILiveTranscriptionLanguage* spokenLanguage,
                                        ILiveTranscriptionLanguage* transcriptLanguage) = 0;
```